A novelist on Claude Max wants her editor to mark up a chapter outline. The editor often forwards mail to an assistant, and the novelist wonders who would end up with access.

Inviting a person by email to an artifact fits here. It is in beta on Pro, Max, Ultra, Team and Enterprise plans. The invited person signs in to Claude and opens the artifact with the access given. Unlike "Anyone with the link," each invitation can be accepted by only one person.

That person isn't necessarily the addressee. Anyone holding the link in the invitation email can accept it with their own Claude account, including someone it was forwarded to, so the assistant could take the editor's place. The exception is an organization that only allows invitations within its parent organization: then only people in that parent organization can accept.